While testing a Zoom sign-in by hand, a hobbyist named Graham copied the code from the browser, went to make tea, and came back ten minutes later to exchange it for a token. Zoom told him it had expired. On another try he got a message that the code was invalid.

The OAuth error reference in the Zoom plugin, a partner-built Claude plugin for Zoom integrations, covers both. Zoom authorization codes, the codes an app trades for tokens, have an expiration time of 5 minutes. Going past that window produces error 4733, "Code is expired". Error 4734, "Invalid authorization code.", means the code is invalid.

The fix for 4733 and 4734 is the same: regenerate the authorization code. Graham should get a new one and exchange it within 5 minutes.